**`effort_levels` and its two companion fields**

`effort_levels` lists the effort levels a model accepts, drawn from `low`, `medium`, `high`, `xhigh`, and `max`. It sits in a `models.settings` entry, which adjusts the model catalog of a self-hosted Claude Managed Agents server. `effort_supported` says whether the model takes an effort level at all. `effort_default` applies to a session whose agent names no level, and it must appear in `effort_levels`. Under `effort_supported: true`, a model lacking built-in levels needs `effort_levels`, and one lacking a built-in default needs `effort_default`.